**I pointed a route in my Claude Platform MCP tunnel at a vendor's MCP server on the public internet, expecting it to relay. It doesn't. Is that a bug?**

That is the intended default. In MCP tunnels on Claude Platform (research preview), the proxy, which is the component that dials your upstream MCP servers, refuses arbitrary destinations as a defense against SSRF (server-side request forgery). Out of the box it dials only the RFC1918 private ranges: `10.0.0.0/8`, `172.16.0.0/12` and `192.168.0.0/16`. When an upstream hostname resolves to an address outside those three blocks, the proxy logs this line:

```
IP validation failed: <ip> is not a private address
```

Look for that message in the proxy's log to confirm the address check is what stopped the request.